**Is it true that a field table isn't enough for a new Claude for Manufacturing handoff contract, and that it needs an example too?**

True. A handoff contract defines the shape that one skill in the plugin emits and another consumes. A new one gives every field three things: a type, a source and a missing behavior, which states what the consumer does when that field is absent (Required, Degrades or Optional). It also includes a worked example. The contracts README explains that the example is what makes a shape mismatch obvious to a reader, something a table of fields does not achieve on its own.